Before pinning a public key, a developer at a self-storage rental company wants to recompute the two hex values delivered beside it, and wonders whether the log's name belongs in the hash input.

It does not. In the key set of the Access Transparency transparency log (beta, Compliance API), `fingerprint` is the SHA-256 of the DER `SubjectPublicKeyInfo`, written as 64 lowercase hex digits. `key_hash` is the first 4 bytes of that digest, 8 lowercase hex digits. For an entry `key` of `log_keys`, in Python:

```python
import base64, hashlib

digest = hashlib.sha256(base64.b64decode(key["public_key"])).hexdigest()
assert digest == key["fingerprint"]
assert digest[:8] == key["key_hash"]
```

Because only key bytes are hashed, `key_hash` stays the same whatever the origin (the log's name). The base signed-note format's key ID for Ed25519 keys works differently: it depends on the name. Use `key_hash` to match a key to a checkpoint's signature line; it is a selector, not an identity.